**If Claude edits things in Millentic through the connector, I'd guess it sidesteps my account's access rights and overwrites resources with no trace. True?**

Both parts are mistaken, going by the Millentic listing in the Claude marketplace. On access, the listing states that every change made through the Millentic connector follows your account's permissions. On traceability, it states that Millentic resources keep a full revision history. The exact wording is: "Every change follows your account’s permissions, and resources keep a full revision history." These are claims from Millentic's listing, and the permissions claim applies to every change, whether Claude is creating something or editing it.